Comparing several companies or products can push Claude's web search tool to 10 or more searches, far above the 1–3 that a single-fact question typically needs. A developer who wants a ceiling should size it to the workload and leave room for failures, because failed searches count toward the total. In the Claude Messages API, that ceiling covers one turn and is called `max_uses`. A research-heavy request might set it like this:

```json
{"type": "web_search_20250305", "name": "web_search", "max_uses": 12}
```